**Asking for or denying one MCP tool at a time**

A host may want a single tool of its sdk-type MCP (Model Context Protocol) server to always ask for permission, or to always be denied, without one rule for the whole server. The TypeScript Claude Agent SDK gained this per-tool control in release 0.3.301, taking effect both on `initialize` and when `setMcpServers()` is called. The policy is written on a `tools` entry in the server config, as `always_ask` or `always_deny`, in the field named `permission_policy`.